A data engineer is debugging a setup in which a secret is supposed to be placed into outgoing requests. She needs three details about the stored credential: the variable's name, the part of the request that receives the secret, and the hosts it applies to.

The Anthropic Terraform provider (public beta) exposes these through the `anthropic_beta_vault_credential` data source, which reads a credential stored in a vault. The block to inspect is `auth.environment_variable`, which has three read-only attributes. `secret_name` (String) is the name of the environment variable. `injection_location` describes where in the outbound request the secret value is substituted. `networking` describes the outbound hosts the secret value is substituted on.

```hcl
output "variable_name" {
  value = data.anthropic_beta_vault_credential.warehouse.auth.environment_variable.secret_name
}
```

`secret_name` gives her the name only. Sensitive fields are never returned in responses.